Hubstaff's MCP server supports four kinds of activity, according to the Hubstaff listing in the Claude marketplace. Users can analyze productivity trends, identify workload imbalances, and surface operational insights. They can also interact with Hubstaff data, and the listing names two ways of doing this: natural language and agent workflows.